**Should images be sent at the largest size allowed?**

The highest supported resolution is not automatically the one to pick. A good balance of performance and cost came from sending images at 1080p, according to Anthropic's internal testing of computer use. That setting sits within what Claude Sonnet 5 handles, since its computer use capability accepts a range of resolutions and tops out at 2576px / 3.75MP, where MP stands for megapixels.